**Claude Desktop's redirect URI for a pre-registered OAuth app (Claude for Government)**

`http://127.0.0.1:53280/callback` is Claude Desktop's redirect URI. In Claude for Government it is needed when a connector, a link between Claude and a service's Model Context Protocol (MCP) server, uses **OAuth (pre-registered app)** authentication. The administrator adds this URI to the app's registration with the server's sign-in provider. A registration that uses a port other than 53280 is matched by setting **Callback port** in the connector wizard, and one that uses `localhost` is matched by setting **Callback host**.